# Timeline of one run: the Claude Code Base Action's PR code review workflow

The README of the Claude Code Base Action, a GitHub Action that runs Claude Code in a workflow, includes an example named "Claude Code Review". A single run proceeds in this order.

1. **Trigger.** A `pull_request` event of type `opened` or `synchronize` starts the `code-review` job on `ubuntu-latest`.
2. **Checkout.** The step `actions/checkout@v6` fetches the code with `fetch-depth: 0`.
3. **Review.** The action runs under the step id `code-review`. Its prompt asks Claude to review the PR changes for code quality, potential bugs and performance issues, and to write the review as markdown text. Two exact Bash commands are allowed in place of all git commands:

   ```yaml
   claude_args: '--allowedTools "Bash(git diff --name-only HEAD~1),Bash(git diff HEAD~1),Read,Glob,Grep,Write"'
   ```

4. **Gate.** The next step, which uses `actions/github-script@v7`, runs only under `if: steps.code-review.outputs.conclusion == 'success'`.
5. **Parse.** Its script reads the file at `steps.code-review.outputs.execution_file`, the JSON log of the run, and parses it.
6. **Extract.** The script walks the log from the end and takes the last `result` event. When no result event was written, it joins the text blocks of the last assistant message that contains text.
7. **Comment.** If review text was found, `github.rest.issues.createComment` posts it on the pull request between the heading "## Claude Code Review" and the footer "*Generated by Claude Code*". With no text, nothing is posted.

The README warns that the base action enforces no trust boundaries of its own. For workflows that process untrusted input, such as fork pull requests, it directs users to `anthropics/claude-code-action` instead.